**Saved sessions on a Windows test machine**

Rosa tests installers on a Windows machine that she reaches through an SSH remote session in Claude Desktop. She wants to continue a Claude Code session saved there, so she selects `/resume` from the slash menu. The list doesn't load, and she sees `Sessions on this host can't be listed.`

The message says that the device or the host doesn't qualify for resuming, and a host that runs Windows is one example, which matches Rosa's case. When the message appears for another reason, her administrator checks the log to find the cause. It is a separate error from `Couldn't load sessions from the host.`, which means that the connection is down or the host gave no usable answer, and for which the user selects **Try again**.